Users adding on-chain wallets to Tres Finance get two ways to supply them: uploading a CSV or Excel file, or entering the wallets manually. Claude presents this as a single-select choice through the `ask_user_input_v0` tool, waits for an answer, and then moves to the corresponding option of Step OC-2 (Option A for files, Option B for manual entry). The question is Step OC-1 in the on-chain flow of tres-wallets-upload, a skill belonging to the TRES Finance plugin for Claude Code.